**Availability of organization webhook endpoints**

Organization webhook endpoints in the Claude API are in beta, and they are not available to organizations with HIPAA readiness enabled. They are webhook endpoints that belong to an organization rather than to one of its workspaces. For other organizations, two conditions apply to update requests: Anthropic must have turned the feature on for that organization, and each request must send `anthropic-beta: webhooks-2026-10-07`. Failing either condition produces a `404`.